A person who turned on the double-tap Option shortcut in Claude Desktop on Mac, and later decides against having Claude open from other apps, can undo that choice whenever they like. The shortcuts belong to quick entry, and disabling them is done inside Claude Desktop's own settings. The location depends on the layout: go to **Settings > Desktop app**, or, if the app shows the older Settings layout, open **Settings > System** and look under **This computer**.